**Will switching on streaming make my overnight Claude API job finish sooner? I've heard streaming is the standard speed fix.**

It isn't a relevant lever for that job. Streaming delivers a Claude API response as it is produced, and its main effect is on the wait people feel; it does less for the total time. That makes it a good candidate when a person is watching the answer arrive, as on an interactive path that currently shows nothing until the response is complete. With an overnight job, nobody is watching, so look elsewhere: check the timing logs and the code to see where the time goes. Even where streaming fits, measure it and run your eval before calling it a win.